**Q: New to the Claude Code VS Code extension. Where do I check my model and account, or adjust the sandbox and the Chrome extension?**

Three dialogs for this arrived in Claude Code 2.1.280 on September 22, 2026:

- **Status:** type `/status` to see the session's version, account, model and server details.
- **Sandbox:** type `/sandbox` or use the panel menu. It covers the sandbox mode, the unsandboxed fallback and excluded commands.
- **Claude in Chrome:** type `/chrome` or use the panel menu. It holds the extension status, the install, reconnect and permissions pages, and the enabled-by-default setting.